`await client.messages.batches.create({ requests })` resolves to a batch object, not to the model's replies. This call in Anthropic's TypeScript SDK submits an array of requests to Claude's Message Batches API, which works asynchronously. On the returned object, `id` identifies the batch and is the argument for later calls to `retrieve`, `results` and `cancel`, while `processing_status` reports the batch's current state.

```typescript
// client is new Anthropic(); requests is an array of { custom_id, params }
const messageBatch = await client.messages.batches.create({ requests });

console.log(`Batch ID: ${messageBatch.id}`);
console.log(`Status: ${messageBatch.processing_status}`);
```